A freelance developer named Tomasz keeps several client projects on Runpod. In a typical week he touches four kinds of things there: pods, serverless, templates and volumes. He asked a colleague whether there was a Claude plugin that could handle this work, and which tools it would rely on.

The Runpod plugin in the Claude marketplace fits. It is Anthropic verified and provides Runpod's official agent skills and MCP server. Its listing says it can "run Runpod tasks (pods, serverless, templates, volumes) with runpodctl and flash."

All four of Tomasz's areas are named in that description, so the plugin's stated scope matches his week. The two tools it uses for those tasks are `runpodctl` and `flash`. He can find the listing at claude.com/marketplace/plugins/runpod.